When Claude should do something through a connector, for instance run a search, create an item, or modify an existing one, the server behind that connector exposes the action in a specific form. The Model Context Protocol (MCP), the open standard that Claude's connectors are built on, names that form a tool. Data for Claude to access goes under a different name, resources.